Priya runs a small physiotherapy practice and has already connected Gmail to Claude. Before she replies to patients who ask for appointments, she copies her week's schedule into the chat by hand, because she assumed the email connection would also show Claude her calendar.

The Gmail connector handles email: searching it, answering questions from it, drafting, sending, replying, forwarding and labeling. Her schedule needs a different connector. A connector is a link between Claude and an outside service, and the one that gives Claude access to calendar information is the Google Calendar connector. It is separate from the Gmail connector and has its own page in the Claude apps documentation.

Priya's next step is to read that Google Calendar page and set up the connector, so that Claude can draw on her calendar information instead of a pasted list of times.